**Adjacent thinking blocks and open tool calls**

Adjacent thinking blocks, meaning those with no other block between them in a turn, are checked together by the Claude API on models with preserved thinking, such as Claude Opus 5.6. If you leave out thinking, drop the whole group or keep the whole group. A separate rule covers tool use: while a tool call is open, send that turn's thinking back, which lets Claude complete the round with its reasoning.